**I assumed interrupting an agent kills its session. What should my Stop button actually expect during an outcome?**

Expect a pause, with the session intact. In Claude Managed Agents (beta), sending a `user.interrupt` event while an outcome (a rubric-graded goal) is active marks that outcome `result: "interrupted"` and leaves the session `idle`. You can then send a new `user.define_outcome` or take a conversational turn with `user.message`.

The `interrupted` result arrives in a `span.outcome_evaluation_end` event even when grading hadn't begun. In that case `outcome_evaluation_start_id` is an empty string, so check it before using it as a lookup key.

Your button needs one special case: if the session is paused at its session budget, the interrupt is accepted and ignored, and the outcome stays active.